To check whether her genealogy research agent pays full price for the same family-tree context on every step, a developer wrote a script that guesses token counts from logs. The agent runs on Claude Managed Agents, and she also wonders how long any reuse lasts.

The script is unnecessary. Prompt caching, which stores a processed prompt prefix so later requests can resume from it, is always on in Managed Agents, where it is in beta. Cache reads (prefix content retrieved from the cache) and cache writes (new content added to it) both appear in the session's usage, so she can read real figures there instead of estimates. On the question of duration, Managed Agents cache entries use a 5-minute lifetime by default.